# Recipe: one Python handler for liveness and thinking progress

A streaming client for the Claude API can use the same event loop to decide whether a connection is alive and to count reasoning tokens. This recipe is plain Python that works on the parsed `data` of each stream event, for a request that sent the `thinking-token-count-2026-05-13` beta header.

A typical input has an empty `thinking` string and a number:

```sse
event: content_block_delta
data: {"type":"content_block_delta","index":0,"delta":{"type":"thinking_delta","thinking":"","estimated_tokens":150}}
```

```python
import time

class ThinkingMonitor:
    def __init__(self):
        self.last_event = time.monotonic()
        self.estimate = 0

    def handle(self, event):
        self.last_event = time.monotonic()  # every event counts
        if event["type"] != "content_block_delta":
            return
        delta = event["delta"]
        if delta["type"] == "thinking_delta":
            self.estimate += delta.get("estimated_tokens") or 0

    def idle_seconds(self):
        return time.monotonic() - self.last_event
```

The clock resets first, before any check on content. While Claude thinks, the API keeps the stream open with events that have no text, so a timer that waits for text would fire on a healthy request. Raising the timeout is the other remedy.

The counter uses `+=` because each value covers approximately the reasoning tokens since the last estimate. The `or 0` handles `null`, which an event carries when it has no estimate. Never judge liveness by the counter: estimates come at irregular intervals, and a gap between them doesn't mean a stall.

The monitor never writes to a content block. That matters for `redacted_thinking` blocks, which have no text field but can still contain these estimate events. If you also build blocks from the stream yourself, that code must tolerate the same case.